**Q: We shrink our release builds with R8. Do I have to write keep rules for the Anthropic Java SDK myself?**

Normally you don't. The SDK does use reflection, but the `anthropic-java-core` artifact is published with a configuration file containing keep rules, and those rules are what make the SDK usable with both R8 and ProGuard. If you depend on `anthropic-java`, you already have the core artifact, because `anthropic-java` depends on it.

R8 and ProGuard should detect the published rules and apply them automatically. If that doesn't happen in your build, you can manually copy the keep rules from `anthropic-java-core` into your own configuration.